`Anthropic` is the synchronous client class of the Anthropic Python SDK. Its `messages.create` method takes `model`, `max_tokens` and a `messages` list, and returns a message whose `content` holds blocks. Each block has a `type`, and blocks of type `"text"` carry the reply in `block.text`.

```python
from anthropic import Anthropic

client = Anthropic()

message = client.messages.create(
    max_tokens=1024,
    messages=[{"role": "user", "content": "Name three prime numbers."}],
    model="claude-opus-5-6",
)

for block in message.content:
    if block.type == "text":
        print(block.text)
```